Homeowners use a renovation estimator to talk through a kitchen remodel with Claude Opus 5.6, and the conversation runs long. Once the big cost breakdown is finished, most questions are small, such as which line covers the tile. The developer wants Claude to put less work into those without losing the prompt cache built on the long history.

Per-message effort, a beta feature of the Claude API, was made for this. The app adds a system message partway through the conversation that names a new effort level for the turns that follow. The request's top-level effort value stays as it was, so the cached prefix of the prompt still matches and the cache is kept. Requests need the `mid-conversation-output-config-2026-07-01` beta header.

```json
{"role": "system", "content": [], "output_config": {"effort": "low"}}
```